**Q: My QuickBooks profit-and-loss pull shows a sensible net income, so the rest of the summary must be fine too, right?**

That doesn't follow, according to Trap 2 in the QuickBooks report traps file of Anthropic's Small Business plugin. The P&L response has a top-level summary that disagrees with its own rows. In the file's example, the rows give an `Expenses` total of `USD 984,590.63`, while the summary shows `totalExpenses: 0`, `summaryBreakdown.expenses: 0`, `grossProfit` equal to total income and `grossProfitMargin: 100`.

`netIncome` is correct because it is computed from the real expense figure. That is why the error stays invisible unless a skill reads `totalExpenses`, `grossProfit` or `grossProfitMargin` directly. A skill that does will report a business with no costs and a perfect margin.